Kwame is finishing a server for a sports club in which only coaches should open training plans. He marked those replies as not for sharing between callers and now wants to skip checking who is asking, reasoning that the label already keeps other members out.

The Model Context Protocol (MCP) specification, version 2026-07-28, rules out that shortcut. The label is `cacheScope: "private"`, a caching hint which means that caches MUST NOT be shared across authorization contexts, such as different access tokens. It governs the reuse of cached responses. Server implementors MUST apply appropriate per-primitive access controls and MUST NOT rely on `cacheScope` alone to prevent unauthorized access to primitives such as tools, prompts and resources. Kwame keeps `"private"` on the `resources/read` results and also has the server verify that the caller is allowed to read the requested training plan before returning it.